**Recording who ended a quality issue**

A quality manager at a machine shop tells the assistant that a long-running defect is finished. She wants the record to show when she said so and under whose name.

The quality register record contract in the claude-for-manufacturing plugin (GitHub repository anthropics/claude-plugins-official) gives each row two close fields. `closed_at` is a timestamp with zone, or null, and holds the moment the user said to close the NCR (nonconformance report). `closed_by` is a string, or null, and holds who said so, as they gave it. The `ncr-writeup` skill writes both, since it is the skill that closes a row on the user's word.

Both fields are required only when `status` is `closed`. The contract's sample row, whose status is `open`, leaves them empty:

```yaml
status: open
closed_at: null
closed_by: null
```